Keeping a React list of video-on participants current in the Zoom Video SDK for Web takes an initial load plus live updates. The initial list comes from `client.getAllUser().filter(p => p.bVideoOn)`, updates arrive through `client.on('peer-video-state-change', ...)`, and `client.off` removes the listener on cleanup. A `'Start'` adds the user if missing, while anything else drops them. The Zoom plugin for Claude's video-rendering guide implements this in its `VideoGrid` component.

```typescript
if (payload.action === 'Start') {
  setParticipants(prev => {
    const user = client.getUser(payload.userId);
    if (user && !prev.find(p => p.userId === payload.userId)) {
      return [...prev, user];
    }
    return prev;
  });
} else {
  setParticipants(prev => prev.filter(p => p.userId !== payload.userId));
}
```